Statelessness describes how the Claude Messages API treats successive requests: earlier turns are not carried forward for you. To hold a multi-turn conversation, put the full history in `messages` on every request. The exception is a conversation that uses a message thread. This Anthropic Python SDK call resends two earlier turns along with the new question.

```python
import anthropic

client = anthropic.Anthropic()
response = client.messages.create(
    model="claude-opus-5-6",
    max_tokens=1024,
    messages=[
        {"role": "user", "content": "I am planning a trip to Lisbon."},
        {"role": "assistant", "content": "Great choice. How can I help?"},
        {"role": "user", "content": "What should I pack for it?"},
    ],
)
```